Browsing the catalog and using the merchant portal's widgets need no credentials for Anthropic's API in the commerce-agents telecom demo, ACME Mobile. Chatting is different. Before a conversation will work in this anthropics/commerce-agents example, a key has to be available either in the environment or in the repo-root `.env` file, under the variable name `ANTHROPIC_API_KEY`.